**I've locked each credential to its own Slack channel. So Claude Tag in one channel knows nothing about the others, yes?**

No. Isolating a credential controls which connected systems a channel's session can act on, but it doesn't isolate what Claude knows. Information moves between channels in two ways. First, the workspace notes that Claude saves from a public channel are read by sessions in every channel of that workspace. Second, Claude can search public channels by keyword without being added to them, the same way any workspace member can. Content from a public channel can therefore be known to Claude elsewhere in the workspace, however narrowly its credentials are applied.